**Reference: the tools of the Rippit plugin**

Rippit, a plugin on the Claude marketplace, gives Claude a data platform for analyzing large datasets. Among other things, Claude can use it to aggregate, pivot and filter results across millions of rows, and to enrich worksheets and export them for use in other tools. The plugin provides 23 tools, sorted here into four groups.

| Group | Tools |
|---|---|
| Tables and data | `list_data_sources`, `upload_csv`, `read_table`, `describe_table`, `describe_column`, `aggregate_table`, `pivot_table` |
| Worksheets | `create_worksheet`, `create_worksheet_template`, `describe_worksheet_template`, `list_worksheets`, `enrich_worksheet`, `get_enrich_status`, `update_enrichment`, `export_worksheet`, `add_formula_column`, `read_formula_syntax` |
| Conversations and quotes | `read_conversations`, `show_conversations_preview`, `find_quotes`, `get_quotes_status` |
| Other | `get_report_guide`, `ping` |

Several names echo the capabilities described above. Aggregating and pivoting are reflected in `aggregate_table` and `pivot_table`. Enrichment appears in three names, `enrich_worksheet`, `get_enrich_status` and `update_enrichment`, while export appears in `export_worksheet`.

The worksheet group is the largest, with ten tools. Two of them concern templates (`create_worksheet_template` and `describe_worksheet_template`) and two concern formulas (`add_formula_column` and `read_formula_syntax`). The tables and data group has seven tools, and the conversations and quotes group has four. Two tools across the whole set have names ending in `_status`: `get_enrich_status` among the worksheet tools and `get_quotes_status` among the tools for conversations and quotes.